Adaeze keeps the spreadsheet of third-party software at a game studio, with one row per tool and a column for its license. A producer has asked to use Anthropic's helper for configuring and debugging the studio's chat agent, and the license cell for that row is still empty.

The helper is claude-tag-troubleshoot, and it is licensed under Apache 2.0. The License heading of the plugin's README, in Anthropic's GitHub repository anthropics/claude-tag-plugins, states "Apache 2.0".

For the description column, Adaeze can note that claude-tag-troubleshoot is a Claude Code plugin that helps users set up and debug @Claude, the agent that responds when someone tags `@Claude` in a connected chat surface. It contains two skills, `config-guide` and `debug-plugins`, and one command, `/claude-tag-troubleshoot:debug-plugins`. Her finished row lists the plugin name, the repository anthropics/claude-tag-plugins, and Apache 2.0 as the license.